Claude Cowork can be used in several places. It runs in Claude Desktop for macOS, Windows, and Linux (beta), on the web at claude.ai, and in the Claude app for iOS or Android. It is also available in the Claude in Chrome side panel, which opens when the user clicks the Claude icon in the toolbar. On Enterprise plans, the side panel has a prerequisite: an owner needs to enable both Claude in Chrome and Cowork in the cloud.